"Model Context Protocol" (MCP) is the seventh module of the Claude Academy course "Claude with Google Cloud's Vertex AI". It covers MCP clients, defining tools with MCP, the server inspector and implementing a client. It then turns to defining resources, accessing resources, defining prompts and using prompts in the client, before an MCP review lesson and a quiz.